Ontora's connector for Claude can be used to organize employee interviews. Working through Claude, a user defines what they want to learn, creates and edits interview campaigns (groups of interviews that share a topic), adds participants and tracks progress. Campaigns can also be started, paused or resumed. Ontora's marketplace listing includes a warning about the start action: "Starting a campaign can send invitations to participants."